No change to ad spend happens without the user approving it, and each new campaign starts out paused rather than running. Those are the conditions under which a Claude plugin from Adspirer creates advertising. Four campaign types are available on Meta (image, video, carousel and Advantage+ catalog), while TikTok builds are video campaigns. The plugin's listing, under the name Adspirer Social Ads, states these formats and limits.